A chief operating officer at a logistics firm has three small AI trials that went well, and the board now asks how those results will reach the whole company. She wants a short list of what has to be in place first.

Anthropic's Enterprise AI Transformation Guide takes up this question in Chapter 04, titled "Step 3: Scale impact." It says that moving from successful pilots to enterprise-wide transformation requires three things. The first is structured training programs. The second is dedicated centers of excellence, which are specialized teams devoted to sustaining and expanding AI capabilities. The third is governance that scales with adoption.

For her board, that means a plan with three parts: who gets trained and how, which team sustains and expands the AI work, and how oversight grows as more employees begin using AI.